**Q: My criteria are pretty broad. Will I get hundreds of companies dumped on me when I prospect with the Common Room plugin?**

The plugin's instructions are written to avoid that. For large result sets, defined as 50 or more results, the Prospector usage guide in the Common Room plugin's prospect skill tells Claude to return the count first and offer to narrow the search. The guide's sample wording is: "I found 500 results. Want to narrow by size or tech stack?" Size and tech stack are the narrowing options in that example. If you pick one, the guide has Claude treat it as an adjustment to the existing filters.